Anthropic's pre-launch survey of small business owners, run before the release of Claude for Small Business (a Claude Cowork plugin that connects Claude to tools owners already use), found that 81% of respondents said they were open to new AI tools. The same owners named their top pain point as employees being unsure how or when to use those tools. Lina Ochman, Anthropic's Head of U.S. SMB, reported both results in an article dated September 10, 2026.